Roughly 10K tokens of tool schemas is the threshold to check before deferring tools on the Claude API. Below it, searching adds more than it saves: in the August 2026 Claude Cookbook cost-optimization guide, schemas totaled a few hundred tokens, and deferral raised the Sonnet medium-effort cost from about $0.050 to about $0.054 per task. When schemas are numerous or heavy, the lever to reach for is tool search with `defer_loading`.